Two clinical professors disagree over lunch. One, in consumer protection, wants to sign off on each student document before it leaves. The other, in criminal defense, finds that rigid and prefers talking through cases with students. They ask which approach is right.

The supervisor-review-queue skill in Anthropic's Claude for Law School Clinics plugin (legal-clinic) does not pick a winner. It calls the use of a formal review workflow "genuinely an open question for clinic adoption" and says the answer depends on student experience level, caseload, and how the professor already runs supervision. Some clinics, it notes, want a formal gate: the student drafts, the professor reviews, and the output releases. Others find that too prescriptive and supervise through case rounds and one-on-ones. Each professor decides at setup and can change it later, and the skill's queue runs only under the "formal review queue" style.